**Q: Claude Managed Agents has two built-in tools that both sound like "search the project". What's the difference?**

You mean `glob` and `grep` in `agent_toolset_20260401`. They look for different things and take different kinds of patterns.

`glob` does fast file pattern matching with glob patterns. It answers the question of which files match, for example all the Python files in a directory.

`grep` does text search with regex patterns. It suits a question such as where a particular function name appears in the text.

An agent working in a codebase can use both: `glob` to find candidate files and `grep` to locate text. Each can be enabled or disabled individually.